**Q: I figured I'd need a regex to pull the function name and arguments out of Claude's reply text. Is there a cleaner way in Python?**

Skip the regex. The Claude Messages API returns a tool call as a structured `tool_use` block in the response content. It carries `name` (which tool), `input` (the arguments) and `id` (which you quote later as `tool_use_id` when returning the result). With the Anthropic Python SDK, where `response` comes from `client.messages.create`:

```python
tool_use = next(block for block in response.content if block.type == "tool_use")
print(f"Claude called {tool_use.name} with {json.dumps(tool_use.input)}")
```

In an example where `claude-opus-5-6` has a `get_weather` tool and is asked about San Francisco, this prints `Claude called get_weather with {"location": "San Francisco, CA"}`. Note that `next` grabs only the first block, and a response may hold several.